**Q: Why does Claude's browser toolset have separate mouse-down and mouse-up actions when there's already a drag action?**

They exist for custom drags. The `left_click_drag` member of `browser_toolset_20260801` (the Claude API's browser use tool) does the whole gesture in one call: press at `from`, drag to `target`, release. When that fixed sequence isn't enough, `left_mouse_down` presses and holds the left button at a coordinate, and a later `left_mouse_up` releases it at a coordinate. None of the three accepts an element reference: `from` and every `target` here are `CoordinateTarget` values. If your application's browser automation can't offer low-level control, withhold the pair in the toolset entry:

```json
{
  "type": "browser_toolset_20260801",
  "configs": {
    "left_mouse_down": { "enabled": false },
    "left_mouse_up": { "enabled": false }
  }
}
```

Still return an error result if a disabled member gets called.